A pool supply dealer has only four months of sales records, none from summer, and wants to know how much extra to buy for June.

Anthropic's small-business plugin addresses this through its inventory-planner skill, which warns against inventing seasonality from partial history. A seasonal multiplier computed from nine months looks exactly like one computed from three years. It gets used to buy real stock, and nobody can tell later which kind it was. The skill's bad example reports `June factor: 1.6x (computed)` from 120 days of data containing no June.

When the data lacks the month in question, the skill tells Claude to say that it cannot compute a season and to ask the owner:

```
120 days of history — no June in there, so I cannot compute a season.
You know this better than the data does. Roughly how much heavier is June?
```